`bundles.targets.create`, called again for a Bundle and a Slack channel or workspace where it is already attached, returns the existing Bundle target. A Bundle is Claude Tag's named set of access, and a Bundle target is one attachment of it. The Claude Tag API is in beta for Claude Enterprise organizations only. In this Python example the second call gets back the target from the first:

```python
client = anthropic.Anthropic()

for _ in range(2):
    target = client.beta.organization.claude_tag.bundles.targets.create(
        "capp_011CZkZjLP1cWxj5EtMmdgbq",
        target={
            "type": "slack_channel",
            "slack_channel_id": "slch_011CZkZmRt4vNq8sHbYw2KdX",
        },
    )
    print(target.id)
```